Someone using Claude Free, Pro, or Max who takes part in a research interview within Claude is using a survey tool called Anthropic Interviewer. A person working through Claude for Work or building on the Anthropic API will not find it there at present, because commercial products such as those two fall outside its current availability. Its home is Anthropic's consumer lineup.